When a new AI law or guidance document appears, an in-house legal team needs to know what, if anything, it has to change. Anthropic's anthropics/claude-for-legal repository on GitHub includes a skill for that question. It measures the new rule against the company's existing AI governance posture and returns gaps, priorities, and a plan for remediation that assigns owners and deadlines. The skill is called reg-gap-analysis, and it ships inside the ai-governance-legal plugin.